Patrons of a library research assistant often send a follow-up before the previous step completes. The developer's habit is to add whatever the patron typed to the very next request, along with any results from the app's background interlibrary searches, which run as async tools.

The Claude Messages API restricts this in one situation. While a server tool call, an MCP connector call, or a run of Claude's code is unfinished, the `user` message can contain only `tool_result` blocks. A server tool or MCP call is unfinished when no later block in the response has its `id` as `tool_use_id`.

Queue the patron's text in the app and keep it there until a response leaves none of those calls or runs unfinished. Then send it. In the meantime, a response with `stop_reason` `pause_turn` is sent back with no `user` message at all.